**Paging through a long memory version history**

A memory store's history can span more than one page of results, so each 200 response from the Claude API carries a cursor next to its array of `memory_version` objects. Sending that string back in the `page` query parameter fetches the next batch, omitting `page` returns the first batch, and a `null` cursor marks the end. In the beta List Memory Versions endpoint, the array is named `data` and the cursor is named `next_page`.

```json
"next_page": "page_MjAyNS0wNS0xNFQwMDowMDowMFo="
```